An internal wiki page at a freight-quote automation company has a blank where a link should be: "To agree to Anthropic's safeguards terms, go to ____." The developer writing it supports a product on Claude Models on Google Cloud (Anthropic managed).

The blank takes the address of the Claude Console's Grants or Programs page:

```
https://platform.claude.com/settings/grants
```

On that page is a button labeled **Open Verification Portal**. An admin clicks it to begin accepting the terms for Enterprise Frontier Safeguards (EFS). From there, the admin follows the instructions for accepting the terms on Claude Models on Google Cloud (Anthropic managed). A company on Claude Platform on AWS uses the same page and button, then follows that platform's own instructions.

The wiki entry should also note the next step, which is asking the Anthropic account team for the remaining setup steps.